**Q: We cache a long system prompt with the Claude API. Product wants new operator rules added during live chats. Will that wreck the cache?**

Editing the top-level `system` prompt would, because caching is a prefix match and a change to the prefix invalidates what follows it. A mid-conversation system message avoids the edit: you append `{ role: "system", content: "..." }` to `messages`, typically right after the latest user message, and leave `system` exactly as it was. The cached prefix survives, and the new rule still carries operator authority.

Check your model first. The feature is model-gated, and a model without support rejects the request with a 400 error reading `role 'system' is not supported on this model`.